Shell history offers a developer two nearly identical variable names for the workspace, and she has to pick one for a knitting-pattern marketplace's tagging script. The script runs the `ant` CLI (1.43.0 or later) on Claude Models on Google Cloud (Anthropic managed), the Claude API that Anthropic operates through a Google Cloud project.

The right name is the one with Google Cloud in it. The workspace ID, which starts with `wrkspc_`, goes in `ANTHROPIC_GOOGLE_CLOUD_WORKSPACE_ID` or is passed with `--google-cloud-workspace-id`. The shorter pair, `ANTHROPIC_WORKSPACE_ID` and `--workspace-id`, makes `ant` send a header that this platform refuses, so neither may be present.

```bash
unset ANTHROPIC_WORKSPACE_ID
export ANTHROPIC_GOOGLE_CLOUD_WORKSPACE_ID="wrkspc_..."
```

She also removes `--workspace-id` from every command in the script, and then runs `ant auth status` to confirm that `Google Cloud` is the active credential.